**An illustrative day with Anthropic's Legal Productivity Plugin**

This timeline follows an in-house lawyer using the slash commands of the Legal Productivity Plugin from the anthropics/knowledge-work-plugins repository.

**Morning.** The lawyer types `/brief daily` and gets a morning brief of legal-relevant items. It summarizes contract requests that arrived overnight, compliance questions, upcoming deadlines and calendar items that need legal prep. With that summary the lawyer orders the day by urgency and deadlines.

**Mid-morning.** A business team wants to start a new engagement with a vendor the company already uses. Running `/vendor-check Acme Corp` searches connected systems and reports existing NDAs (non-disclosure agreements), MSAs (master services agreements) and DPAs (data processing agreements), with expiration dates and key terms. The lawyer learns whether existing terms are enough or a new NDA is required.

**Midday.** A vendor question arrives, and `/respond [inquiry-type]` produces a reply from the templates the team has configured. Besides vendor question, the supported types include data subject request, discovery hold, NDA request and any custom categories the team defines.

**Afternoon.** A colleague raises a specific legal question, so the lawyer uses the second mode of the briefing command, which returns a research brief. Should a situation start developing, the third mode gives a rapid brief on it. All three modes look like this:

```
/brief daily          # Morning brief of legal-relevant items
/brief topic [query]  # Research brief on a specific legal question
/brief incident       # Rapid brief on a developing situation
```

At every step the plugin assists with workflow and does not provide legal advice. Its disclaimer says that licensed attorneys should review AI-generated analysis before it is relied upon for legal decisions.